A screenwriting-feedback service already has Zero Data Retention (ZDR) enabled for its organization on Claude Platform on AWS. Its developer wants to move the script-notes feature to Claude Opus 5.6 while leaving that feature under ZDR, and is unsure whether both are possible.

Claude Opus 5.6 is a Covered Model. Covered Models require 30-day data retention unless the organization qualifies to use them under ZDR, so the existing arrangement might not extend to it. The first step is to ask the Anthropic account representative whether the organization qualifies.

If the answer is no, two routes remain. The developer can keep workloads that need ZDR, such as the script notes, on a model that lacks the 30-day requirement. Alternatively, the team can look at the other ways to use a Covered Model and see whether one suits the feature.